The `handbook-updates` skill in Anthropic's employment-legal plugin checks `## Matter workspaces` in the practice-level CLAUDE.md. If `Enabled` is `✗`, the default for in-house users, the skill uses practice-level context and the matter machinery stays invisible. If matter workspaces are enabled and no matter is active, Claude is told to ask which matter the work is for, and the user either says `practice-level` or runs:

```
/employment-legal:matter-workspace switch <slug>
```